A finance tool at a veterinary clinic chain guesses Claude spending by counting characters in exported conversations and multiplying by a rough rate. The developer resorted to this after finding no usage numbers in the export.

The export comes from the Compliance API's session endpoints for Claude Enterprise, and those do not include token usage or cost. This holds for both families: local sessions on users' machines (`/v1/compliance/apps/sessions/local`) and remote sessions in the cloud (`/v1/compliance/apps/sessions/remote`).

Two sources supply real figures. The Claude Enterprise Analytics API provides token usage and cost. OpenTelemetry logging also includes them, but it is available for Cowork and Claude Code, and it streams to an OTLP collector that the company runs itself. The developer can drop the character count, feed the finance tool from one of these, and keep the Compliance API for transcripts.